A recipe-scaling feature in a restaurant-supply app has been through a full cost-reduction search on the Claude API. The developer picked a Claude model, an effort level and an edited prompt, then ran all three together against the eval in one final check. Every pass condition was met, and now she is tempted to spend another week hunting for a few more percent.

That final check is the joint confirm, and its pass conditions are its gates. In an eval-driven search for lower cost at equal-or-better quality, the overall stopping rule is short: when the joint confirm passes its gates, ship. The search is finished at that point, so she deploys the confirmed configuration. Because the model and effort changed, prompt-cache health should also have been re-verified: breakpoints set, no dynamic content in the cached prefix, and `cache_read_input_tokens` nonzero in responses.